**Q: A departing EFS customer still has open Safety Cases. Can we archive their workspace and delete the profile now, and let them reply later?**

Close the cases first. On Claude Platform, deleting the user profile of an Enterprise Frontier Safeguards (EFS) customer with a linked workspace begins with stopping every request that carries the user profile ID. After that, have the customer respond to their open Safety Cases, and wait until those cases close.

Replying later is risky because archiving the linked workspace detaches its bucket. Once the bucket is detached, Anthropic might not read a Safety Case response.